The alts-brief skill (`/alts-brief`) in Anthropic's Claude for Financial Advisors plugin makes no fund recommendations. It prepares a meeting-ready brief on a client's alternative investments ("alts", such as private equity funds), drawn from the alts platforms iCapital, Addepar and CAIS. Within that brief, Claude is told to report what is on the platform and to flag what needs attention. The skill does not suggest adding, dropping or replacing a fund or a manager, and it lists fund recommendations as out of scope.